Over the years, a podcast-editing service has collected several Claude organizations: one from a hackathon, one for a discontinued experiment, and one that employees use daily. While enrolling to offer Anthropic's safeguards program to its customers, the admin reaches a step about the company's in-house organization and considers picking any of them as a placeholder.

A placeholder would be permanent. The setup steps on the **Enterprise Frontier Safeguards** (EFS) card in the Verification Portal can create or link the company's internal organization, and that link can't be undone.

The internal organization matters because a company offering EFS on Claude Platform keeps its own use of Claude in an organization separate from the one carrying customers' traffic. The admin should settle which organization that is, and read what can block EFS for an internal organization, before accepting the terms and working through the steps.